**The memory tool, text editor tool and other supported tools (Google managed)**

The memory tool and the text editor tool both work with Claude Models on Google Cloud (Google managed), the offering that Google operates as part of Google Cloud's Agent Platform. They fall under the offering's support for tool use, which also covers the Bash tool, the computer use tool, the browser use tool and the web search tool. Web search should not be confused with web fetch: web fetch, code execution and advisor are server-side tools that this offering doesn't support.